# Design note: three layers of CA trust on macOS for Claude Desktop on 3P

A TLS-intercepting proxy presents its own certificate authority (CA), and Macs running Claude Desktop on 3P (third-party inference) can be given that CA at three levels. Add the second and third only when verification fails.

**Layer 1: System keychain.** The app trusts the OS certificate store and sets up the agent (the Claude Code engine) to trust the System keychain alongside its bundled roots. This is normally enough.

**Layer 2: a file for the agent.** `NODE_EXTRA_CA_CERTS` (Claude Desktop 4.16336.0 or later) names a single PEM file with every needed private root, optionally with intermediates. It goes in the `env` block of Claude Code managed settings; `launchctl setenv` does nothing for Claude Desktop. In Claude tab sessions the file substitutes for the CA list supplied by the app, so a private CA missing from it can break there.

**Layer 3: a file for command-line tools.** `curl` and `git` in a local Code session ignore `NODE_EXTRA_CA_CERTS`. Set both `CURL_CA_BUNDLE` and `GIT_SSL_CAINFO`, in the same `env` block, to a separate PEM file stored under `/Library/Application Support/ClaudeCode/`. It holds `/etc/ssl/cert.pem` first, then all private CA certificates that `curl`, `git`, `pip` and Python's `requests` need. It displaces any CA file named in git's `http.sslCAInfo`, pip's settings, or a `requests` session.

Layers 2 and 3 share these rules:

- All users can read the file, and only administrators can change it.
- New managed settings can replace Claude Desktop's policy, including the sandbox, so a device's first settings include `parentSettingsBehavior`. Existing settings keep that key as it is.
- Claude Desktop is quit and reopened after the change.